**Setup window `.reg` export (Claude Desktop v2.37337.1, 3P)**

The `.reg` export in the Setup window for third-party (3P) deployments was changed in Claude Desktop v2.37337.1 (2026-10-13) to write Windows machine policy under `HKEY_LOCAL_MACHINE` instead of user policy under `HKEY_CURRENT_USER`. Importing the exported file now needed administrator rights. Deploying it as user policy was still possible, but only after replacing `HKEY_LOCAL_MACHINE` with `HKEY_CURRENT_USER` in the file.